**Q: Quick check on the Claude Messages API: `ContentBlockSourceContent` allows only text and image blocks, yes?**

Yes. `ContentBlockSourceContent` is a union type, meaning that a value takes one of several listed shapes, and it has exactly two:

```
ContentBlockSourceContent = TextBlockParam or ImageBlockParam
```

A value is therefore either a `TextBlockParam` object or an `ImageBlockParam` object. This is much narrower than the similarly named `ContentBlockParam`, which covers `TextBlockParam`, `ImageBlockParam`, `DocumentBlockParam` and 13 more variants. A `DocumentBlockParam`, for instance, is a valid `ContentBlockParam` but is not one of the two shapes of `ContentBlockSourceContent`.